# How to pull one week of Claude Tag spend per Slack user

Claude Tag is Claude working in Slack. These steps retrieve its spend from the Usage and Cost Analytics API, with one row per Slack user per day.

**1. Confirm access.** The Analytics API is available to organizations on a Claude Enterprise plan. Calls need an API key that carries the `read:analytics` scope, and the organization's primary owner is the only person who can create one. The owner does this at `claude.ai/admin-settings/api-access`. Store the key in the `ANALYTICS_API_KEY` environment variable for the command below.

**2. Send the request.** Call `GET /v1/organizations/analytics/cost` and put `claude_tag_user_id` in `group_by[]`. Because the endpoint is in beta, the `anthropic-beta: analytics-usage-cost-2026-08-24` header belongs on every request.

```bash
curl --globoff "https://api.anthropic.com/v1/organizations/analytics/cost?\
starting_at=2026-09-01T00:00:00Z&\
ending_at=2026-09-08T00:00:00Z&\
group_by[]=claude_tag_user_id&\
time_bucket_width=1d&\
products[]=claude-tag&\
limit=1000" \
  --header "anthropic-version: 2023-06-01" \
  --header "anthropic-beta: analytics-usage-cost-2026-08-24" \
  --header "x-api-key: $ANALYTICS_API_KEY"
```

The `starting_at` and `ending_at` values span the week from September 1 to September 8, 2026, and `time_bucket_width=1d` gives daily rows.

**3. Collect the remaining pages.** Check `has_more` in the response. If it is `true`, take the response's `next_page` value, pass it as the `page` parameter, and send the request again. These follow-up calls need the beta header as well. Keep going until you have every row.